**Q: Builds on my Claude Code self-hosted runner fail with "Resource temporarily unavailable," but recent kernel log lines show nothing. Does that rule out the process limit?**

No, recent lines aren't enough. The kernel writes its message only the first time it refuses a process or thread in a given cgroup, so the entry may be old. Search the host's entire kernel log, with `dmesg` for example, for a line containing `cgroup: fork rejected by pids controller in` along with a cgroup's path. Finding it means that cgroup reached `pids.max`, the file holding its process and thread limit. The error you quote is the standard message for `EAGAIN`, which a refused call returns. Claude Code self-hosted environments are in public beta on Team and Enterprise plans.